**Whose data a Claude Desktop export zip file holds (Claude for Government)**

The export zip file in Claude Desktop connected to Claude for Government is the file you use to move your data to another computer. It holds the Claude Desktop data of the Windows, macOS, or Linux account you're logged in to, and it contains only what's stored on the computer you export from. On a shared computer account, everyone who logs in with that account shares one history, so their data ends up in the zip file as well.